**Setting interrupts on a Zoom Contact Center queue**

Giving a queue a menu-based interrupt in the Zoom Contact Center API requires a POST to `/contact_center/queues/{queueId}/interrupt_menu`, the operation `assignQueueMenuBasedInterrupt`. Clearing that interrupt menu configuration is a DELETE on the same path, identified as `deleteQueueInterruptMenu`. The queue's interrupt settings are changed elsewhere, with PATCH on `/contact_center/queues/{queueId}/interrupt`, and that call goes by the operation ID `updateQueueInterrupts`.